Connect, describe, send: a first call from Java to the Claude API follows that order. Connecting means creating a client that finds its own credentials in the environment. Describing means choosing a model (here Claude Opus 5.6), capping the tokens at 16000 and adding a question. Sending returns Claude's reply as an object. In the Anthropic Java SDK these steps are `AnthropicOkHttpClient.fromEnv()`, `MessageCreateParams.builder()` and `client.messages().create(params)`, which yields a `Message`.

```java
import com.anthropic.client.AnthropicClient;
import com.anthropic.client.okhttp.AnthropicOkHttpClient;
import com.anthropic.models.messages.Message;
import com.anthropic.models.messages.MessageCreateParams;

AnthropicClient client = AnthropicOkHttpClient.fromEnv();
MessageCreateParams params = MessageCreateParams.builder()
    .model("claude-opus-5-6")
    .maxTokens(16000L)
    .addUserMessage("What is the capital of France?")
    .build();
Message response = client.messages().create(params);
```